# Briefing for security teams: who does what in Idira Secure AI Agents

**Subject:** Idira Secure AI Agents, the Palo Alto Networks plugin on the Claude marketplace. The points below reflect what the plugin's listing claims.

**The security team's job is registration.** Each MCP (Model Context Protocol) server or database that Claude should reach gets registered in Idira, and this is done once per resource. There are two places a resource can come from: the curated catalog that Idira provides, or the organization's own environment.

**Claude's route is the broker.** After registration, Claude gets to the server or database by way of the Idira Identity Broker, the governed path that the plugin provides between Claude and those resources.

**Idira's job covers sign-in and credentials.** Idira handles the sign-in step and also holds the credentials. The listing names three kinds:

- PAT (personal access token)
- OAuth
- API key

The listing states the consequence directly: "nothing sensitive sits in Claude's configuration or on a user's laptop." Those are the two locations that it says stay free of sensitive material, because Idira keeps the credentials instead.

**The plugin lists two tools.** Their exact names are:

```
list_database_targets
run_query
```

**Division of work in brief.** The security team registers each resource one time, Idira signs users in and keeps the PAT, OAuth and API key credentials, and Claude reaches the registered servers and databases through the Idira Identity Broker.